A developer who asks only to make a Claude application faster, with no mention of slow outliers, a deadline or a target, gets work aimed at the typical request and no particular number to hit. The typical request is the middle one, with half of requests quicker and half slower, known as the median or p50. That is the assumed starting point of the `/claude-api latency-optimize` workflow, and raising any of those three concerns changes it.